**Briefing: checks on the pinned CLI version in claude-agent-sdk-python**

*Scope.* The anthropics/claude-agent-sdk-python repository records a pinned Claude Code CLI version as `__cli_version__` in `src/claude_agent_sdk/_cli_version.py`. Its verify skill (`.claude/skills/verify/SKILL.md`) explains how to exercise the build and release scripts from end to end with no network access. It applies to changes in `scripts/download_cli.py`, `scripts/build_wheel.py`, `scripts/update_cli_version.py` and `scripts/_cli_version_validation.py`. Two of the flows it recommends concern the pin.

*Writing the pin.* `update_cli_version.py <version>` reaches the entire surface of the version validator. Given a concrete version, it writes the file. The following inputs each make it exit 1 with a distinct message, and the file stays untouched:

- `latest` or `stable`
- `v2.1.207`
- `next`
- `2.1`
- a quote-breakout string

*Reading the pin.* `build_wheel.py --skip-sdist` reads the pinned version and then chains into `download_cli.py`. The skill directs the tester to damage `_cli_version.py` inside the sandbox copy in four ways: replace the version with a moving tag, use single quotes, fill the file with garbage, or delete it. In every case the build must fail before any subprocess is spawned. The ordering is part of the requirement, so a failure that arrives after a subprocess has started does not pass.

*Bypassing the pin.* `build_wheel.py` accepts `--cli-version <v>`, which skips the pinned value. The skill describes this option as an intentional escape hatch and notes that the release workflow does not use it.